**Q: I switched from the NPM package to the CDN script for Zoom's Video SDK. I figured there'd be a global called `ZoomVideo`, same as my import, but `ZoomVideo.createClient()` fails. Isn't that the name?**

Not on the CDN. The CDN build of the Zoom Video SDK for web exports a global named `WebVideoSDK`, so you have to define `ZoomVideo` yourself from its `.default` property. The partner-built Zoom plugin's troubleshooting guide (anthropics/knowledge-work-plugins) shows both setups; use whichever matches how you load the SDK:

```javascript
// NPM
import ZoomVideo from '@zoom/videosdk';

// CDN
const ZoomVideo = WebVideoSDK.default;  // Note: .default!

const client = ZoomVideo.createClient();
```

Once `ZoomVideo` is set to `WebVideoSDK.default`, the `createClient()` call is written the same way as with NPM.